# How to start the Bedrock setup for the Claude Office add-in

Anthropic's claude-for-msft-365-install plugin includes a setup wizard, `/claude-for-msft-365-install:setup`, that configures the Claude Office add-in to call an organization's own cloud. On the Bedrock path the add-in talks to AWS Bedrock directly.

**1. Gather three prerequisites.** The admin needs the AWS account ID with a region that has Claude model access (usually `us-east-1`), the Azure tenant ID, and the `aws` CLI configured against the target account. The tenant ID comes from the Entra admin center or from `az account show --query tenantId`.

**2. Register Entra as an OIDC identity provider.** This is the first of three `aws iam` calls. The API requires a certificate thumbprint. AWS validates major identity providers through its own trust store, but the parameter can't be omitted, so the wizard computes a SHA-1 fingerprint with `openssl`:

```bash
ISSUER="login.microsoftonline.com/${TENANT_ID}/v2.0"

THUMBPRINT=$(openssl s_client -servername login.microsoftonline.com \
  -connect login.microsoftonline.com:443 </dev/null 2>/dev/null \
 | openssl x509 -fingerprint -sha1 -noout | cut -d= -f2 | tr -d ':')

aws iam create-open-id-connect-provider \
  --url "https://${ISSUER}" \
  --client-id-list "${CLAUDE_APP_ID}" \
  --thumbprint-list "${THUMBPRINT}"
```

`TENANT_ID` holds the Azure tenant ID, and `CLAUDE_APP_ID` holds the client ID of the Entra app that the add-in signs in as.

**3. Create the role and its permissions.** The second call, `aws iam create-role`, makes a role named `ClaudeBedrockAccess`. The third, `aws iam put-role-policy`, attaches a policy named `BedrockInvoke` to it.

**4. Record the manifest values.** The manifest is the XML file that the admin deploys through M365 Admin Center. For Bedrock it carries `aws_region` and `aws_role_arn`, which has the form `arn:aws:iam::<account>:role/ClaudeBedrockAccess`. Add `entra_sso=1` when generating it, because Bedrock needs the user's Entra ID token as the STS web identity.